**"Held by Code Review's findings"**

**Held by Code Review's findings** is a **Claude Approvals** check title telling you to fix the findings that Code Review posted on the GitHub pull request and then push. There is a second route for some people: if the `findings` list in the policy (the file `.claude/approvals.yml`) names you, you can resolve the findings' threads. Should the check still be held after the threads are resolved, push a fix.